**Is Claude Pro something I should buy for my whole company, or just for me?**

*We're a six-person design studio and I was about to sign everyone up for Pro. Is that the right plan?*

The Claude Pro plan is a paid plan for the Claude chat experience, and it is aimed at individual consumers. If your studio wants to use Claude together as a team, look at the Team and Enterprise plans, which are the ones meant for organizations. Pro fits when you're subscribing for yourself. Check location as well before you buy: Pro is currently available only in certain supported locations.